**Why some Claude Code plugins change without a version bump**

A maintainer edits plugin files, leaves the version string alone, and finds that users already have the edits the next time they start a Claude Code session. That is expected when those users added the marketplace (the plugin catalog) from a local path and the plugin loads in place. In that arrangement Claude Code reads the maintainer's current files each time a session begins, and `version` plays no part in deciding what the user gets.